One of Sofia's tool sets renders long sales reports and needs about two minutes per call, while her other tools answer quickly. She would like a time limit for the report tools alone, without changing the `MCP_TOOL_TIMEOUT` setting.

The `timeout` option of `createSdkMcpServer()` does this in TypeScript Agent SDK v0.3.248 or later. It sets the timeout in milliseconds for that server's tool calls, and Claude Code applies it to the server in place of `MCP_TOOL_TIMEOUT`:

```typescript
import { createSdkMcpServer } from "@anthropic-ai/claude-agent-sdk";

const server = createSdkMcpServer({
  name: "reports",
  tools: reportTools, // definitions created with tool()
  timeout: 180000,
});
```

The value must be a whole number of at least 1000, and Claude Code ignores anything else. Had Sofia written `180` while thinking in seconds, or a fraction such as `1500.5`, the setting would have been ignored.